**Tidying up the history breaks prompt reuse**

Before each turn, Diego's customer-support bot rewrites old messages to shorten them. His model, system prompt and tools never change, yet the cached prompt isn't fully reused.

The beta Messages API names this case. When a request supplies `diagnostics.previous_message_id` to identify the previous request, the response's `diagnostics.cache_miss_reason` explains why the prompt cache could not fully reuse that request's prefix. The variant `BetaCacheMissMessagesChanged` is reported when `model`, `system` and `tools` all match but `messages` differ in an earlier entry instead of only having entries appended.

The distinction is between adding and editing. A `messages` array that only gained new entries at the end does not fit this reason, while one with an altered earlier entry does. Seeing this variant, Diego can stop inspecting his tool definitions and system prompt and look at the rewriting step.